A biotech lab's IT engineer wants the Slack workspace's existing Claude settings tracked in Terraform. An organization owner configured them earlier, and the engineer wants them carried over intact.

Anthropic's Terraform provider imports a Claude Tag workspace the same way it imports a channel, with two differences: the address uses `anthropic_beta_claude_tag_slack_workspace`, and the ID is the `slws_` ID that List Slack Workspaces returns.

```hcl
import {
  to = anthropic_beta_claude_tag_slack_workspace.main
  id = "slws_..." # replace with the ID from List Slack Workspaces
}
```

This block takes the place of a handwritten resource block. He runs `terraform plan` with `-generate-config-out` set to a file name, and Terraform writes a resource block with the stored settings there. After reviewing it, he runs `terraform apply` and can then delete the `import` block. The Claude Tag API is in beta, for Claude Enterprise organizations only.